Data has to land in the correct locations, and existing formulas have to stay intact, when an Income Statement, Balance Sheet and Cash Flow template is filled in. To that end Claude is instructed to read the rows first: each tab's model title, the section headers, the units row ($ millions, %, x), the Actuals and Estimates column headers, the period labels, and which cells hold inputs and which hold formulas, a difference typically shown by font color. This up-front review of the layout comes from the 3-statement-model skill in the model-builder plugin of anthropics/financial-services, Anthropic's GitHub repository.